**One giant generated pattern that matches nothing**

Dev, a platform engineer, scripted a single pattern that lists every team, service, and extension in curly braces. The rule stopped applying to those files.

Claude Code rules in `.claude/rules/` accept several patterns under `paths` and support brace expansion:

```markdown
---
paths:
  - "src/**/*.{ts,tsx}"
  - "lib/**/*.ts"
---
```

Each brace group multiplies the result. `src/*.{ts,tsx}` becomes two patterns and `{a,b}/{c,d}/*.{ts,tsx}` becomes eight. A rule's entire `paths` list shares one budget of 1,000 expanded patterns and 4 MiB. When a pattern would exceed it, Claude Code uses that pattern unexpanded, and its literal braces match no files. That is what happened to Dev.

Splitting the pattern into several braced lines within the same rule doesn't add room, since the budget is shared. Patterns without braces don't count against it, so he rewrites the list with broad brace-free globs.